`Sdk::builder()`, on the class `OpenTelemetry\SDK\Sdk`, starts the chain that registers a tracer provider globally in PHP. For tracing the Anthropic PHP SDK, the chain sets the provider, sets a propagator, and ends with `buildAndRegisterGlobal()`. The Claude API client created afterward is a plain `new Client()` with no arguments. Below, `$tracerProvider` is a `TracerProvider` you have already built.

```php
use Anthropic\Client;
use OpenTelemetry\API\Trace\Propagation\TraceContextPropagator;
use OpenTelemetry\SDK\Sdk;

Sdk::builder()
    ->setTracerProvider($tracerProvider)
    ->setPropagator(TraceContextPropagator::getInstance())
    ->buildAndRegisterGlobal();

$client = new Client();
```